**Q: Can I block one specific model in Claude Code without rewriting our whole allowlist?**

Yes. Claude Code 2.1.283, released September 25, 2026, added a managed setting named `deniedModels` for blocking specific models. The block holds even when `availableModels`, the managed list of allowed models, permits the same model. If a model is covered by both settings, it is blocked.

In practice, an administrator can leave `availableModels` as it is and name the unwanted model in `deniedModels`. The same release added a separate managed setting, `availableModelsMatch`, whose `"exact"` value limits each `availableModels` entry to the version it names. That one keeps unlisted new releases out, while `deniedModels` targets models you pick.